# Questions and Answers on the Sentry Triage Report

**What produces `TRIAGE_REPORT.md`?**
A scheduled Claude Managed Agent, defined in the Sentry triage quickstart at `managed-agents/sentry` in the anthropics/claude-quickstarts repository. It works through Sentry's hosted MCP server and writes the one-page file to `/mnt/session/outputs/`.

**Which issues does it cover?**
The agent searches the selected project for unresolved issues seen during the last 24 hours. It then collects more detail for the candidates with the highest impact: representative events, stack traces, release context and trace context.

**How are issues sorted?**
There are four classes, namely new, regression, escalating and ongoing. The ranking is by users affected.

**Where does the root-cause analysis come from?**
When Seer is available, the agent asks it for root-cause analysis and remediation guidance, calling `analyze_issue_with_seer` on the top issues.

**What happens if the organization cannot use Seer?**
The run continues. The agent gives up retrying and offers model hypotheses, clearly labeled.

**Can a reader tell which case applied?**
Yes. Seer availability is stated explicitly in the report, next to the evidence, the root cause and the remediation guidance.

**How does a change to the agent reach later reports?**
After editing the quickstart's files, run `setup.sh` once more. Any edits are published as a new agent version, and the deployment, which is what the cron schedule fires, is re-pinned to it. The Sentry credential from the earlier setup is reused.